**When Claude API calls are more than five minutes apart**

Request spacing determines how a prompt cache should be configured. Once the pause between calls that share a cached prefix runs past five minutes, two remedies apply: a keep-alive, or the 1-hour cache TTL, which sets how long the entry lives. A job that fires only every few hours gains nothing from the one-hour setting, because the interval exceeds it.